The placeholder in "{YourAgentName} Powered by Claude" stands for the name that a partner's agent already has. Filling it with an agent called Ledgerly, for instance, produces "Ledgerly Powered by Claude". The branding guidelines for Claude Managed Agents (beta) list this pattern as allowed for partners with an existing agent name. Using it is a choice, since Claude branding is optional, and the product should still maintain the partner's own branding.